A sales manager assumes that as long as no hourly rate appears on outgoing paperwork, nothing sensitive can escape. A colleague asks whether that is really the only risk.

The Claude for Manufacturing plugin's `secret-config.md` file says it is not. The plugin produces two documents that leave the building: the customer quote and the supplier RFQ (request for quotation) package. According to that file, both have leaked, and neither leak was a rate. One was a note inside a customer's quote explaining which margin rule had been applied and that a different rule existed for a named other customer. The other was the incumbent supplier's unit price and PO number, included in a package going to that incumbent's competitors. These two cases sit behind the plugin's outbound document check, which covers pricing policy, names and purchase history as well as rates.